**Getting Claude to ask again about an app's messages**

If Claude has started acting on messages from an in-conversation app without checking first, the cause can be an earlier choice of **Always allow** for that app's messages. The connector's tool permissions are where that choice is reversed. Without it, Claude needs consent before acting: the user either allows the message or sends it from the message box themselves. These rules govern messages that come from the app of an interactive connector.